**Does Anthropic's commerce material only cover buyer-facing bots?**

*We build for sellers, and I'd written it off as a shopper-only thing tied to one SDK.*

It covers both sides, and it isn't tied to one SDK. Anthropic's commerce agent guide is built around an open-source blueprint for shopping agents and for merchant agents. That blueprint runs on all three paths for building with Claude:

- the Messages API, where you write the agent loop and run your own tools and infrastructure
- the Claude Agent SDK, which provides the loop and tool execution in a process you operate
- Claude Managed Agents, where Anthropic hosts the loop, tool execution and runtime

A seller-focused team can start from the merchant agent side on whichever path suits it. The guide is at https://platform.claude.com/docs/en/about-claude/use-case-guides/commerce-agents.